**Q: I'm a product owner. In Claude Academy's AI-native SDLC playbook, am I supposed to write the spec myself once my intent gets approved?**

No. In the playbook's requirements and design play, Claude writes the spec and you review it. The starting point is `intent.md`, the file that records what was asked for. After you approve it, Claude turns it into `spec.md`, a combined requirements and design spec. Claude is guided by your organization's skills, meaning your brand, security, compliance and UX policies written in a form Claude can apply.

The aim is a document the engineering team can plan against, with any areas of concern flagged in it. Your job is to read that output critically, not to draft it.